The `k12-lesson-plan-creation` skill, which builds standards-aligned lesson plans for Claude for Teachers, quotes the academic standard verbatim exactly once. Its output contract handles all other mentions differently: in places such as prerequisite grounding and forward connections, a standard is referenced by its code plus a gist of ten words or fewer. The full text of a standard is never pasted in again. This is among the contract's hard requirements on brevity.